The Gmail inbox traps guide in Anthropic's Small Business plugin compares two searches for one label, run on the same inbox at the same moment:

| Query | Threads returned |
|---|---|
| `label:Label_2` (the ID for "Leads") | 0 |
| `label:Leads` (the display name) | 201 |

The Gmail connector's `list_labels` reported that the label held 219 messages, so it was real and populated even though the ID form matched nothing.